**The eligibility mark on a profile that already exists**

The eligibility mark can be added to a user profile that was created earlier. In Enterprise Frontier Safeguards (EFS, beta) on Claude Models on Google Cloud (Google managed), each end customer has their own user profile, with an ID starting with `uprof_`. Standard onboarding creates the profile and marks it as eligible in one call. When the end customer has a profile already, the platform drops the creation part and marks the existing one as eligible.